**Algorithm: which credential does a Claude Tag rule event belong to?**

In the Activity Feed, a proxy rule is either a domain entry or the hosts and paths that get a Bundle credential, so a `ccr_agent_proxy_rule_` event may or may not concern a credential. The Claude Tag API behind these events is a beta for Claude Enterprise organizations only.

Resolve an event in three stages.

1. **Read a direct field.** For a credential, `ccr_agent_proxy_rule_created` and `ccr_agent_proxy_rule_updated` carry its `id` in `injected_credential_id`. When the credential was deleted with the API, `ccr_agent_proxy_rule_deleted` carries it in `cascade_trigger_credential_id`.
2. **Fall back to the creation event.** Look up the `ccr_agent_proxy_rule_created` event that shares the `rule_id` and take its `injected_credential_id`. An unset value marks a domain entry, whose `id` is the `rule_id` itself. The lookup fails if the feed never recorded the creation.
3. **Follow rotations.** `ccr_agent_proxy_credential_rotated` stores the old `id` in `previous_credential_id` and the new one in `credential_id`.

This Python function works on dicts of event fields that the application has already sorted by event name:

```python
def credential_for(rule, created_by_rule_id, later_rotations):
    cred = (rule.get("injected_credential_id")
            or rule.get("cascade_trigger_credential_id"))
    if not cred:
        created = created_by_rule_id.get(rule.get("rule_id"))
        if created is None:
            return "unknown"  # creation was not recorded
        cred = created.get("injected_credential_id")
        if not cred:
            return None       # domain entry
    for r in later_rotations:  # oldest first
        if r["previous_credential_id"] == cred:
            cred = r["credential_id"]
    return cred
```

The returned ID can be compared with `credential_id` on `ccr_agent_proxy_credential_created`, `ccr_agent_proxy_credential_updated`, and `ccr_agent_proxy_credential_deleted` events.